Three container definition files and a nonstandard stack name make up the setup behind a climbing gym's membership agent. The developer about to update it wants each command in the procedure to address the whole stack, not a fragment of it.

For a Docker Compose upgrade of self-hosted Claude Managed Agents, two environment variables handle this, and both are set in the terminal used for Compose commands. When a stack uses extra Compose files, `COMPOSE_FILE` lists all of them, and that list includes `docker-compose.yml` itself plus `docker-compose.override.yml` if there is one. A two-file example looks like this:

```bash
export COMPOSE_FILE=docker-compose.yml:docker-compose.egress.yml
```

The gym's list would name all three of its files. Because its stack also has a custom project name, the developer exports that name as `COMPOSE_PROJECT_NAME`.